**From failure to error code on a 2026-07-28 MCP connection**

When a required mirrored header is absent or holds the wrong value, a modern-era MCP server answers HTTP 400 with JSON-RPC code `-32020`. A request that leaves out a client capability the server requires also gets HTTP 400, with `-32021`. An unsupported version is the third 400 case: the error lists the versions the server supports in `data.supported`, under code `-32022`, UnsupportedProtocolVersion. A method that is not found differs in status, returning HTTP 404 with `-32601`.